The CiteLLM connector for Claude, which supplies citations for answers about PDFs, has five evidence and export tools:

```
citellm_review_evidence
citellm_validate_evidence
citellm_export_pdf
citellm_export_report
citellm_export_xlsx
```

CiteLLM also offers `citellm_list_templates`, `citellm_save_template` and `citellm_usage`. These eight tools belong to the set of 15 shown on CiteLLM's Claude marketplace listing, where the remaining seven handle and read PDFs.